**I assumed a DELETE on a memory store returns an empty body. Is there anything to parse?**

There is a body. The Claude API's beta Delete a Memory Store endpoint, `DELETE /v1/memory_stores/{memory_store_id}`, returns a `BetaManagedAgentsDeletedMemoryStore` object, which is a confirmation that a `memory_store` was deleted. It has three fields:

- `type`, with the value `"memory_store_deleted"`.
- `memory_store_id`, a string holding the ID of the deleted store.
- `id`, a deprecated string that holds the same ID. Use `memory_store_id` instead.

The object is only a confirmation. The store, its memories and its memory versions are no longer retrievable once you receive it, and the deletion can't be undone.